Streaming belongs among the proposed latency changes for a Claude API application when two conditions hold: the code does not stream yet, and a person watches the response arrive. The proposal should state the benefit honestly, which is that the wait people feel shrinks more than the total time does. Like any latency change, it counts as a win only once the project's eval shows that quality held and a measurement shows that the wait fell.